On Monday morning the only analyst at a fast-growing fitness app finds three requests waiting. Finance wants revenue by plan, marketing wants campaign results, and support wants ticket volumes. Two of the three teams will have to wait.

Anthropic's Claude Tag guide for startups, published November 13, 2026, describes this problem: at a fast-growing startup every function wants numbers, and the data team has to decide whose request comes first. Its answer is to connect Claude Tag to the company's data. Claude Tag is Claude added to a Slack channel, with connectors that link it to the team's tools.

According to the guide, once that connection exists "anyone can ask in plain English without waiting in the data team’s queue." The analyst's colleagues would post their questions in a channel such as #data-requests, which is one of the guide's example channels, and put one question in each thread.